**Downtime and data loss risks when moving to self-hosted Claude Managed Agents 0.20.0**

Two risks shape the plan for upgrading self-hosted Claude Managed Agents to 0.20.0. The first is downtime: the server can't be reached during the switch between releases, so schedule a maintenance window. The second is lost writes. Returning to the old release may mean restoring a backup, which discards all data written since. The cause is an irreversible database schema change that the upgrade applies, known as a migration.